**Why replayed thinking blocks are rejected after a deploy**

A release rewrites one tool's schema, and ongoing Claude conversations that replay their history begin failing with status 400. The thinking blocks in that history were invalidated by the change, and the cached prefix was lost as well. Rejection happens for every account on Claude Mythos 5.2, Claude Fable 5.2, Claude Sonnet 5.6 and Claude Opus 5.6, and possibly on further models that perform the check. The cause is an edit to the tool's entry in `tools[]` partway through the conversation.